**I skimmed the listing for "Measure twice, cut once" at Code w/ Claude 2026, and I came away thinking it's only about code review catching problems after Claude Code writes the code. Did I read that right?**

Only half right. "Measure twice, cut once: Closing the gap between AI intent and execution," a Code w/ Claude 2026 session, describes two guardrails for code quality. The first sits upfront: improving the input that is fed to Claude Code. Core code reviews are the second, and they act as the downstream guardrail. The session also covers agent orchestration and team-wide collaborative planning that feed into Claude Code.